Working through the Claude Academy course "Claude with Amazon Bedrock" in the evenings, Kwame learns that the tool descriptions his server returns are not shaped quite the way Amazon Bedrock wants them. He opens a blank Python file and starts planning a helper to reshape each one.

The course project already includes that code. The `to_bedrock_tools` function in `core/bedrock.py` translates MCP tool definitions into the format Claude understands on Bedrock, and the project handles the conversion automatically. It is needed because MCP, the open standard that his server and client use to communicate, has its own format for tool schemas, slightly different from what Bedrock requires. Kwame can discard his helper and continue with the client. The function is part of the course project's code, so an application of his own on Bedrock would still need a conversion step.